A setup checklist for Enterprise Frontier Safeguards (EFS) on Amazon Bedrock, currently a beta, usually covers getting access from AWS, following AWS's setup guide, and connecting your own Amazon S3 bucket. One more item belongs on the list for some organizations: finding out what a particular program needs on Bedrock. The item applies if the organization intends to use the Cyber Verification Program.